Over the winter closure, a seasonal campground wants its reservations-summary agent switched off. The developer's plan is to tear the setup down in November and rebuild it from notes in April.

Deployments in Claude Managed Agents (beta) have methods for suspending and resuming, so the rebuild is unnecessary. She can call `pause` in November and `unpause` in April. The Python and TypeScript methods are:

```
client.beta.deployments.create
client.beta.deployments.update
client.beta.deployments.pause
client.beta.deployments.unpause
client.beta.deployments.archive
client.beta.deployments.run
```

After reopening, `run` gives her a way to run the deployment, and a separate resource, deployment runs, lets her look at its runs through `list` and `retrieve`. Its spelling depends on the language: `client.beta.deployment_runs.list` in Python and `client.beta.deploymentRuns.list` in TypeScript. For the Go method names of both resources, the Go SDK's repository is the place to check.